# Twelve Tool Calls and One Clearing Event

Consider an agent on `claude-opus-5-6` that has made twelve tool calls while researching a topic. Each call added two things to the history: a tool use, which holds the tool name and parameters Claude sent, and a tool result, which holds what came back. The request turns on tool result clearing, a strategy of the Claude API's beta context editing feature (beta header `context-management-2025-06-27`), by naming only its type:

```python
context_management={"edits": [{"type": "clear_tool_uses_20250919"}]}
```

Because no options are given, every default is in force.

**Before the threshold.** While the prompt stays at or under 100,000 input tokens, nothing is removed. That figure is the default `trigger`. A custom `trigger` can be measured in `input_tokens` or in `tool_uses`, and clearing starts once the prompt exceeds it.

**Crossing it.** The twelfth result pushes the prompt past 100,000 tokens. The API works from the oldest tool interaction forward, and `keep`, which defaults to 3 tool uses, preserves the newest use/result pairs. Calls ten, eleven and twelve stay whole.

**What the older calls lose.** Only their results go. `clear_tool_inputs` is `false` by default, so Claude's original calls and their parameters stay visible. Setting the option to `true` clears the parameters along with the results.

**The exception.** Suppose the application answered call two with `status: "running"`. That call is not cleared and neither are its results, however old it is. No configuration option of this strategy overrides that.

Two options played no part here. `clear_at_least` has no default value, so no minimum amount had to be met, and `exclude_tools` has none either, so no tool was protected by name.